**Fallback model: where later turns go**

On Claude Platform, a fallback model is a second Claude model that answers a request after the originally requested model has refused it. Its role extends past that single response. Once the fallback model has answered, the following turns of the same conversation should be sent to it as well, not returned to the model that declined. For example, if Claude Sonnet 5.5 refuses and `claude-sonnet-5` produces the answer, the next user message in that conversation belongs on `claude-sonnet-5`.